**`/code-review` effort levels in Claude Code**

`/code-review` changed how it runs at its upper effort levels in Claude Code 2.1.232 (August 13, 2026). At high, xhigh and max effort, the review began running in a background agent. The other effort levels already worked that way, so the change brought these three levels in line with the rest.